**Custom XML tag names in Claude prompts**

The name of an XML tag in a Claude prompt can be one the author makes up. A useful name describes the content that the tag holds. Sales data, for example, can be wrapped like this, with a placeholder standing for the inserted records:

```
<sales_records>
{sales_records}
</sales_records>
```

The wrapper makes it immediately clear what the enclosed content represents. Beyond marking where the data begins and ends, the name `sales_records` itself gives Claude context about what type of data is inside.